**Do we pay for Claude Enterprise usage before or after we use it?**

*I get that the seat fee doesn't cover usage. I just can't tell when the money leaves our account.*

The timing depends on how you bought the plan. On a self-serve Claude Enterprise plan, purchased online, you pay first: usage is covered by credits that you buy upfront. On a sales-assisted Enterprise plan, set up through Anthropic's Sales team, you pay afterward: usage is billed monthly in arrears, meaning the bill covers what your team has already consumed. Either way, usage in Chat, Claude Code and Cowork is charged at standard API rates on top of the seat cost.